`code_execution_20260120` is the oldest code execution tool version that the Claude API accepts alongside web search or web fetch tools dated `_20260209` or later. Include it, or a later version, when the application needs code execution for its own purposes, such as data analysis, file processing or visualization. The API rejects older code execution versions in combination with those web tools.

```json
{
  "tools": [
    { "type": "web_search_20260318", "name": "web_search" },
    { "type": "code_execution_20260120", "name": "code_execution" }
  ]
}
```